When a Zoom flow provides a 1-hour access token and no refresh token, an app keeps its API access by requesting a new token before the current one expires. Attempting a "refresh" is the wrong approach there, because no refresh token exists. The Zoom plugin's oauth skill, in Anthropic's knowledge-work-plugins GitHub repository, names the two flows that work this way: S2S OAuth and Chatbot.